Faced with nine tutorials and one free afternoon, a computer science lecturer had to decide which notebook her students should open first. The example bank of the launch-your-agent skill, collected 2026-06-14, gives a direct answer for the Claude Managed Agents guided tutorials: it marks CMA_iterate_fix_failing_tests as "The entry point."

The tutorial teaches the basics: agents, environments and sessions, along with file mounts and the streaming event loop. It does so through a do→observe→fix loop on a failing test suite, so students see those pieces working on one concrete job. The notebook belongs to Anthropic's official cookbooks, found in the managed_agents/ folder of the anthropics/claude-cookbooks repository and rendered on platform.claude.com/cookbook.